Vendor-check, a skill in Anthropic's Legal Productivity Plugin, sets a priority order for searching the systems that may hold information about a vendor. CLM (Contract Lifecycle Management) comes first and CRM (customer relationship management) second. Email is third, documents are fourth (for example Box, Egnyte or SharePoint), and chat is last (for example Slack or Teams). Each system is searched only if it is connected.